Each time the support operations lead at a travel agency updates the agents' Claude Plugin, he records what changed in a separate spreadsheet. The sheet drifts out of date, and nobody can match its rows to versions.

The Claude Plugins API can keep that text with the version itself. Create Plugin Version (`POST /v1/organizations/plugins/{plugin_id}/versions`, available only to Claude Enterprise organizations) accepts an optional form field, `release_notes`, of up to 5,000 characters. The notes are stored with the version and shown in its version history in claude.ai.

```bash
-F 'files[]=@/path/to/file' \
-F 'release_notes=Adds a checklist for rebooking requests.'
```

The returned `PluginVersion` object gives `release_notes` back as supplied. When an upload includes no notes, the field is null, so a script that prints them should handle that case. An entry longer than 5,000 characters needs trimming first.